Chasing noise is what happens when a developer keeps edits to a Claude-powered app because the eval score went up, while the untouched baseline already jumps around from one repeat run to the next. Under those conditions a gain looks the same as random variation. Running more reps (repeats) addresses it, and so does switching to a steadier slice of the eval. The property to look for before hill-climbing is low run-to-run variance at small rep counts.